Generating the report for a Claude app eval involves two roots: the results sit in the project under `.claude/hillclimb/<flow>/`, and the builders sit under the claude-api skill's base directory. Staying in the project and writing out the skill path lets both resolve.

```bash
R="<base directory>/shared/evals/report"
B="$R/build-report.mjs"; [ -f "$B" ] || B="$R/build-report-lite.mjs"
node "$B" .claude/hillclimb/<flow>/
```

The last line also works with `bun`, depending on which runtime is on PATH. The `[ -f "$B" ]` test keeps the full viewer, `build-report.mjs`, when present and falls back to `build-report-lite.mjs`.